**Q: I'm wiring up my own HTTP client to list a Claude Tag Bundle's GitHub repos. Which version and beta headers does that call take, and what values do I put in them?**

Get Bundle Repositories (`GET /v1/organizations/claude_tag/bundles/{bundle_id}/repositories`), a beta endpoint of the Claude API, accepts two such headers, and both are marked optional. `anthropic-version` is a string. `anthropic-beta` is an array of `AnthropicBeta` values. Anthropic's sample request for the endpoint sends both of them, with these values:

```
anthropic-version: 2026-10-21
anthropic-beta: experimental-claude-tag-2026-10-21
```

Copying those two lines into your client reproduces the sample's version and beta settings. The same sample passes the API key in an `Authorization: Bearer` header.